# Forum answer: "Can I replay an old session's events into a new one?"

**Question.** I use Claude Managed Agents (beta) from Python. I copied the user events of a finished session, including tool results and about 130 file-based documents, into `initial_events` for a fresh session. Creation fails. Why?

**Answer.** Two separate rules are in the way.

The first concerns event types. `initial_events` is the list a session receives as it is created, and at that moment the agent hasn't taken a turn. `user.tool_result`, `user.custom_tool_result` and `user.tool_confirmation` all respond to a turn, so none is accepted. Nor is `user.interrupt`, since no turn is there to stop. Strip all four types.

The second concerns size. More than 100 file-sourced `document` content blocks returns a 400, and the count runs across the entire list, so spreading 130 over several messages doesn't help. Watch the body too: anything over 32 MB returns a 413.

A `user.message` is a valid seed. Build it in this shape, then confirm what was stored:

```python
seed = {
    "type": "user.message",
    "content": [
        {"type": "text", "text": "List the files in the working directory."}
    ],
}

seeded_session = client.beta.sessions.create(
    agent=agent.id,
    environment_id=environment.id,
    initial_events=[seed],
)

for event in client.beta.sessions.events.list(seeded_session.id):
    if event.type == "user.message":
        for block in event.content:
            if block.type == "text":
                print(block.text)
```

The loop walks the session's events, keeps the user messages, and prints each text block. `client` is the SDK client, and `agent` and `environment` must already exist. If you run on Amazon Bedrock, most standard session samples need changes.